**I'd love for Claude to keep an eye on my production app without me kicking anything off each morning. How do people usually wire that up?**

Build it as a GitHub Action that runs automatically every day. The action monitors your production environment and delegates the entire debugging process to Claude, so nobody has to start a debugging session by hand. This is the design shown in the Claude with Amazon Bedrock course on Claude Academy, where the daily run pulls recent CloudWatch logs, has Claude identify and attempt to fix the errors, and opens a pull request for review. The workflow needs AWS permissions for CloudWatch access and repository write permissions to do that.